Refreshing AWS credentials from `/login` became an option in Claude Code 2.1.186, provided that `awsAuthRefresh` is configured. The entry reads "Claude Platform on AWS - refresh credentials". That release also introduced a warning for cases where auto mode is unable to locate the `it2` CLI, and the warning accompanied the new setting `teammateMode: "iterm2"`.